**Does blocking Claude Mobile apps wipe our data from every phone? Does it delete people's chats?**

Neither is quite right. Under the Mobile app restriction setting (Team and Enterprise plans), nothing is deleted from the user's account.

What happens on the phone depends on the app version. Newer Claude Mobile app versions may hide your organization and later remove its saved copy from the phone, including unsent drafts. Older versions are blocked too, but they may show a generic error and they don't remove saved data. A phone that's offline keeps its copy, so you can't count on the restriction to clear every device.